# Design note: improving Claude Tag's answers through channel memory

**Context.** Claude Tag, Claude added to our IT help channel as @Claude, gives requests their first response from the knowledge base and passes on those that need the owner, the person who makes the decisions. This note describes how the owner keeps that behavior accurate.

**Mechanism.** Claude stores its instructions for a channel in channel memory. The memory is open to the channel: anyone in it can read the instructions and correct them.

**Practice 1: sample early answers.** During the first weeks, the owner reads a selection of Claude's answers. For each one, the owner opens the linked article and confirms that the answer agrees with the policy. A mismatch is corrected in the thread where it occurred.

**Practice 2: correct routing mistakes and have them remembered.** Routing can fail in two directions. Claude may answer a request that should have gone to the owner, or it may send the owner a request that it could have answered. In both cases the owner points this out in that thread and asks Claude to update its memory for the channel. Claude then applies the correction to the requests that follow.

> @Claude, this one should have come to me. Please update your memory for this channel.

**Practice 3: write rules for recurring requests.** Once the same kind of request has come in repeatedly, the owner can add two things to memory: who handles that kind, and how duplicates are to be treated. Every later request in the channel falls under the rule.